On his first week as a business analyst, Kwame inherits a large board that his predecessor filled over many months. He has two jobs: find out what is on it, and fix a process chart that no longer matches how the team works.

Two skills in the Miro plugin for Claude Code match these jobs. The /miro-browse skill explores and summarizes what is on a Miro board, which gives Kwame an overview of the inherited material. The /miro-diagram skill creates diagrams and also updates them, so it covers the outdated chart as well as any new one he needs.

```
/miro-browse
/miro-diagram
```

With his Miro workspace connected, Kwame can share the board URL and describe each job in plain language, and the right skill loads automatically. The plugin's listing offers "Create a flowchart for the login flow" as a sample diagram request.